**Worked example: draining the work queue after a webhook (Claude Managed Agents, Python SDK)**

Self-hosted workers for Claude Managed Agents, a beta feature, take work items from an environment's queue and run the sessions' tool calls. When a webhook handler triggers the worker, it claims the items itself and processes each one:

```python
import os
import anthropic

environment_key = os.environ["ANTHROPIC_ENVIRONMENT_KEY"]
environment_id = os.environ["ANTHROPIC_ENVIRONMENT_ID"]
client = anthropic.AsyncAnthropic(auth_token=environment_key)


async def run_queued_work() -> None:
    async for work in client.beta.environments.work.poller(
        environment_id=environment_id,
        environment_key=environment_key,
        block_ms=None,
        reclaim_older_than_ms=2000,
        drain=True,
        auto_stop=False,
    ):
        await client.beta.environments.work.worker(workdir="/workspace").handle_item(
            work_id=work.id,
            environment_id=environment_id,
            session_id=work.data.id,
            environment_key=environment_key,
            work_secret=work.secret,
        )
```

The poller is an async iterator, and each `work` that it yields supplies three arguments. `work.id` identifies the work item. `work.data.id` is the session ID, a different value read from the nested `data` object. `work.secret` is the per-session secret.

That secret is what allows `handle_item()` to mount the session's memory stores. A worker polling through `run()` holds it already, but here the handler does the claiming, so it has to forward the value as `work_secret`.

Inside `handle_item()`, skills are downloaded, tool calls are run and results are posted back before the method returns. The loop awaits that return before moving to its next item.

`/workspace` is a precondition: create it on the handler host, writable by the handler's user, before launching the handler.